A target, in Claude connector file transfers under the experimental `io.modelcontextprotocol/files` MCP extension, is the entry that tells Claude where to send an uploaded file or where to fetch a downloaded one. Its URL can be as long as 8,192 bytes. It can carry 16 headers, each with a name of up to 128 bytes and a value of up to 4,096 bytes. An oversized URL or header set makes Claude refuse the upload request, or drop that file from a download.